On her first week at a research desk, a junior associate is told to refresh the written case for one of the team's holdings. She types `/thesis` and presses enter before remembering to say which company she means, and she worries that Claude will pick one on its own.

The `/thesis` command in the equity-research plugin of Anthropic's GitHub repository anthropics/financial-services, which creates or updates an investment thesis, covers this case. Its instruction to Claude reads: "If a ticker is provided, use it. Otherwise ask the user which position to review." A ticker is the company's stock symbol, and it is the command's argument, shown by the hint `[company ticker]`. Since she supplied none, the command directs Claude to ask her which position to review. When she includes the ticker after `/thesis`, the command directs Claude to use that ticker.